**Connection pool of 99, environment base URL and webmock in Ruby**

A default connection pool size limit of at least 99 dates from 2025-05-15 in the Anthropic Ruby SDK. Other abilities share that date: testing with webmock, converting recursively with `#to_h`, reading (but not writing) base client options as attributes, and taking the base URL from an environment variable. All of them shipped in the pre-1.0 release 0.1.0-beta.7.